An estimator who works in Cowork hears that a colleague at another desk supplied the shop's hourly figures through a system setting, and she wonders how to get hers in. The Claude for Manufacturing plugin has two routes for commercial rates, with the full rule in `shared/secret-config.md`. The first is an `MFG_*` environment variable, which wins when it is set. The second is a confirmed rate in the `## Plant rates` file, written by onboarding step 10 after the plant has seen it and said yes. Cowork users have only the second route, so the estimator goes through step 10. The rates file shows both routes like this:

```markdown
- **Labor rate:** confirmed 71.00/hr - given by Pat Doyle, 2026-10-02
- **Burden rate:** set in environment (MFG_BURDEN_RATE)
```